One replayed request from a beekeeping journal assistant fails for a reason unrelated to edited history. In the saved JSON results, the developer finds only an error type and a field path, and suspects that the file was cut short.

The file is complete. `drop_block_probe.py` replays captured conversations against the Claude API to test preserved thinking, the check (on Claude Fable 5.1, among other models) that replayed `thinking` blocks match the conversation that produced them. API validation messages can echo values from the request, and a capture holds users' real conversations. With `--json`, the probe therefore reduces every error other than the conversation check's own 400s to its type and field path, which keeps message content out of the shareable output.

The full error text still prints on the terminal, so the developer reads the complete message there.